# Postmortem: A Ticket Tool That Ran When It Should Not Have

**System.** An internal Rust service drives a Claude Managed Agents session (beta, under `client.beta()`) and implements a custom tool, `create_ticket`, in its own code.

**What happened.** Some tickets were created for calls that already had a result. The handler ran the tool on every `AgentCustomToolUse` event and kept no state between events.

**Causes.** The handler ignored `evaluated_permission`, although each value calls for a different response. `Allow` means run now and reply with `BetaManagedAgentsEventParams::user_custom_tool_result(id, output)`. `Ask` means reply with `user_tool_confirmation(id, decision)` and hold the call until the server echoes an approval. `Deny` needs no reply, as the server answers it. The handler also assumed that a call always precedes its result, but a `UserCustomToolResult` event can arrive before the call it belongs to.

**Fix.** Two collections were added: `approved`, a `HashMap` of allowed calls keyed by `call.id`, and `closed`, a `HashSet` of call IDs that have a result.

```rust
// Event = BetaManagedAgentsStreamSessionEvents
// Decision = BetaManagedAgentsUserToolConfirmationResult
// `run` executes the tool and sends its String output.
Event::AgentCustomToolUse(call) if closed.contains(&call.id) => {}
// the arm that matches on call.evaluated_permission follows here
Event::UserToolConfirmation(echo) => {
    if let (Some(call), Decision::Allow) = (approved.remove(&echo.tool_use_id), echo.result) {
        run(&call.id, &call.name, &call.input).await?;
    }
}
Event::UserCustomToolResult(result) => {
    approved.remove(&result.custom_tool_use_id);
    closed.insert(result.custom_tool_use_id);
}
```

**Resulting behavior.** A paused ticket call now executes only when its entry is still in `approved` and the echoed result is `Allow`. A result that shows up first puts the ID in `closed`, and the guard arm, placed ahead of the other custom tool arm, discards the late call. A result that arrives while a call waits in `approved` removes that entry.